**Q: I added `new BetaCompact20260112Edit()` to my Claude request in C#. Since the class name already says "Beta", I can skip the beta flag, can't I?**

No, set both. In the Anthropic C# SDK, the compaction edit class `BetaCompact20260112Edit` goes together with the flag string `compact-2026-01-12`, and the matching date in the two names is a handy check. They occupy different properties of one beta `MessageCreateParams`: the edit belongs in the `Edits` list of `ContextManagement`, and the flag belongs in `Betas`.

```csharp
Betas = ["compact-2026-01-12"],
ContextManagement = new BetaContextManagementConfig
{
    Edits = [new BetaCompact20260112Edit()],
},
```

Compaction is a beta feature, so that `MessageCreateParams` comes from `Anthropic.Models.Beta.Messages`, and the request is sent with `client.Beta.Messages.Create`.